**Q: What does `include_inherited=true` change on the Claude Tag list endpoints?**

It changes what `settings` means for each item. The flag works on two endpoints in Anthropic's beta API:

```
GET /v1/organizations/claude_tag/slack_channels
GET /v1/organizations/claude_tag/slack_workspaces
```

With `include_inherited=true`, each listed channel or workspace has `settings` holding what applies in it, inherited values included. If one of the settings levels could not be read, the request fails with 503 rather than resolve against that level. Pagination is tied to the flag too: a `page` cursor resumes only a request that has the same `include_inherited` value, so keep the value constant from the first page to the last.